**`audioop-lts` for tau2-bench on Python 3.13**

`audioop-lts` is the backport that tau2-bench, Sierra's open-source benchmark for agentic tool use, needs when the active interpreter is Python 3.13. The τ-bench setup guide (`TAU_BENCH_SETUP.md`) of Anthropic's "Picking the Right Model" workshop gives the command:

```bash
pip install audioop-lts
```

Python 3.13 removed `audioop` from the standard library. Until the backport is in place, every `tau2 run` crashes with `ModuleNotFoundError: No module named 'audioop'`. The guide notes that Python 3.12 does not need this step.